**Q: What's a Claude SDK platform client supposed to do about API resources the platform doesn't offer?**

There are two accepted outcomes. Either the resource is left off the client's type, so it isn't part of what that client declares, or using it fails with an error that says the platform doesn't serve it. The CLAUDE.md contributor file of anthropics/anthropic-sdk-typescript gives this as a rule shared across the Claude SDKs. Platform clients in that repository are the packages under `packages/{aws,bedrock,foundry,google-cloud,vertex}-sdk`. If you are adding to one of them and meet a resource its platform lacks, pick one of those two treatments.